A doc, deck or other artifact made in Claude starts out closed to everyone but its creator. To let colleagues in, the creator invites them and sets what each one is allowed to do, keeping in mind that every invited person must have a Claude account. These choices are made by clicking Share, found at the artifact's top right.